**The `environment_variable` vault credential**

`environment_variable` is a Claude Managed Agents vault credential keyed by `secret_name`. It is stored as an opaque placeholder and substituted only at egress, so the agent never sees the value. An optional `injection_location` `{header, body}` scopes where in the outbound request substitution happens: the API default is both, while credentials created in the Console use header only. The credential has its own `networking.allowed_hosts`, separate from environment-level networking, and both must allow the host. It is not yet supported on self-hosted environments, and it breaks SigV4 and other signature-based clients.